# Practice problems: compaction in the Claude tool runner

These exercises cover the TypeScript and Ruby SDK versions that use Claude API version `2026-10-21`. Compaction is the summarizing of a conversation, and in these versions it is a server-side beta feature.

**Problem 1.** A Ruby developer converts an old setting and writes this. What is wrong?

```ruby
runner = client.beta.messages.tool_runner(
  # ...
  betas: ["compact-2026-01-12"],
  context_management: {
    edits: [{type: :compact_20260112, trigger: {type: :input_tokens, value: 30_000}}]
  }
)
```

*Answer.* The shape is right, but the trigger is too low. The smallest allowed threshold is 50,000 tokens. With `value: 100_000`, the same code is the replacement for `compaction_control: {enabled: true, context_token_threshold: 100_000}`.

**Problem 2.** A TypeScript file imports `@anthropic-ai/sdk/lib/tools/CompactionControl` and passes `compactionControl` to `toolRunner`. What happens after the upgrade?

*Answer.* The module no longer exists, and TypeScript flags `compactionControl` as an unknown property because the parameters type lacks it. The option was already unusable in v0.129.0, where passing it threw an `AnthropicError`.

**Problem 3.** An agent should compact when it finishes a phase of work, whatever the token count. Which method does that?

*Answer.* Call `runner.compactBeforeNextTurn()` in TypeScript, or `compact_before_next_turn` on the runner in Ruby. These methods leave the timing to your code.

**Problem 4.** Name two options of server-side compaction besides the trigger.

*Answer.* `pause_after_compaction` and custom `instructions`.